**I expected `user_id` and group info on every chat project usage row, but they're missing. And should I key my tables on the group name?**

Those fields depend on grouping. The Claude API's Get Chat Project Usage endpoint (`GET /v1/organizations/analytics/apps/chat/projects`, Claude Enterprise plan, `read:analytics` key) includes `user_id` only when the request has `group_by[]=user_id`, and `rbac_group_id` only when it has `group_by[]=rbac_group_id`.

Key your tables on `rbac_group_id`, not the name. `rbac_group_name` is the group's display name and appears alongside the id when name resolution is available, but it is null if the group was deleted or its name could not be resolved. `rbac_group_id` remains the stable key in those cases.